**Q: I'm a founder, not a lawyer. I figure the commercial-legal plugin locks me out of drafting and review once I admit that during setup?**

It doesn't. The cold-start-interview skill (anthropics/claude-for-legal) has Claude tell non-lawyers that every feature is open to them: research, review, drafting, tracking. Two things change. First, outputs are framed as research for attorney review instead of verdicts like "GREEN — sign it". Second, the plugin pauses before steps with legal consequences: signing a contract, sending redlines to a counterparty, accepting or declining a renewal. At that point it asks whether you've reviewed with an attorney and prepares a short brief for that conversation. Claude is to explain this once, not on every output.